**Anthropic quotes a DeepSWE "cost per task." Is that per solved task, and what's in the set?**

It is the total cost of a run divided by 113, the number of tasks in the set, so the divisor is not the count of solved tasks. DeepSWE comes from Datacurve (arXiv:2607.07946, 2026). Its 113 tasks are original, long-horizon engineering problems spread across five languages, and program-based verifiers check the results.

Treat Anthropic's single-model effort sweeps on DeepSWE, where one Claude model is run at several effort levels, as approximate. Each is a single run, and its price is computed from token counts as a cache-aware approximation. The executor-plus-advisor pairings, by contrast, ran twice each on August 7, 2026, with advisor tokens metered per request.